Each quarter, a fitness app ships something new: first group challenges, then a wearable, now coaching plans. Every launch brings a kind of support message that the team's trained classifier has never seen, and someone has to re-tag old data before the sorting works again.

When categories are likely to change or evolve, ticket routing with Claude is a better fit than traditional machine learning (ML). An established traditional ML approach is laborious and data-intensive to alter. Claude adapts easily to changed class definitions, or to entirely new classes, without extensive relabeling of training data. For the fitness app, the developer routes tickets with a classification prompt sent through the Claude API, and handles the coaching launch by giving Claude a definition of the new coaching category.